**Spotting when Claude.ai skills or the Claude API in Artifacts was toggled**

Switching the Claude API in Artifacts setting or the Claude.ai skills setting leaves an entry in the `updates` of a `claude_organization_settings_updated` activity, which the Compliance API serves at `GET /v1/compliance/activities`. Comparing `previous_value` with `current_value`, each a boolean or null, shows the direction of the change. The Artifacts entry has the type `claude_api_in_artifacts_enabled`, and the skills entry has the type `skills_enabled`.